**The best tier misses the floor at every effort level**

Imagine a migration where the top Claude tier in the search grid is run from low effort up to high and never reaches the quality floor set in advance. The result says the eval is at or beyond what the models can do, so there are no savings to hunt for, and any upgrade is a quality story. The developer ends the cost search and says so. Delivering this verdict is the second job of the staircase walk's entry, known as the regime test.